**I run stable and latest release channels for my Claude Code plugin. I fast-forwarded the `stable` branch, so stable users should have the new code now, but they don't. Doesn't moving the ref count as an update?**

Not on its own. Claude Code spots updates by comparing versions, so if the ref advances while the plugin's version stays the same, users remain on their cached copy. With release channels (two marketplaces pointing at different refs of one plugin) you have two fixes. Either give the two refs different versions in `plugin.json`, or leave `version` out so the commit SHA is what sets them apart.